**Code review: first arguments on nested organization resources (Anthropic TypeScript SDK)**

A pull request for an admin script contained these calls to the Anthropic TypeScript SDK, with `{ ...params }` as each request's parameter object:

```ts
await client.organization.plugins.installationSettings.list(pluginID, { ...params });
await client.organization.plugins.installationSettings.update(pluginID, { ...params });
await client.organization.plugins.versions.download(pluginID, { ...params });
await client.organization.telemetryDestinations.workspaces.add(destinationID, { ...params });
```

**Line 1 is correct.** Listing a plugin's installation settings takes the plugin ID, calls GET /v1/organizations/plugins/{plugin_id}/installation_settings, and returns a `PluginInstallationSettingsPageCursor`.

**Line 2 passes the wrong identifier.** A single installation setting is addressed by its target, the last segment of /v1/organizations/plugins/{plugin_id}/installation_settings/{target}. `update(target, { ...params })` posts to that path and returns a `PluginInstallationSetting`. Its counterpart, `remove(target, { ...params })`, sends DELETE there and returns a `DeletedPluginInstallationSetting`.

**Line 3 needs the version first.** `download(version, { ...params })` returns a `Response` from GET /v1/organizations/plugins/{plugin_id}/versions/{version}/content. The same order applies to `retrieve(version, { ...params })`, which returns a `PluginVersion` from GET /v1/organizations/plugins/{plugin_id}/versions/{version}.

**Line 4 needs the workspace ID first.** `add(workspaceID, { ...params })` posts to /v1/organizations/telemetry_destinations/{destination_id}/workspaces/{workspace_id} and returns a `TelemetryDestinationWorkspace`. `remove(workspaceID, { ...params })` issues DELETE on that path and returns a `DeletedTelemetryDestinationWorkspace`.

The corrected lines are:

```ts
await client.organization.plugins.installationSettings.update(target, { ...params });
await client.organization.plugins.versions.download(version, { ...params });
await client.organization.telemetryDestinations.workspaces.add(workspaceID, { ...params });
```

In all three fixes, the first argument is the last identifier in the endpoint path rather than the ID of the parent resource.